Darnell, a real estate agent, heard from a colleague that old chats in the Claude app can be ticked off and removed as a group. He opened his list of conversations, saw only titles of listing descriptions he had drafted, and concluded that there was nothing to tick.

The boxes are there, but each one shows up on hover. In Recents, the conversation list reached by hovering over the left side of the window and selecting "View all", Darnell moves his pointer over a conversation and its selection box appears. Checking that box marks the conversation for bulk deletion. He repeats the hover and check for every listing draft he no longer wants, then clicks the "Delete Selected" button to delete the ones he checked.